**Is there an Anthropic webinar on running Claude Code through Google Cloud?**

Yes. Anthropic's claude.com site hosts an on-demand technical webinar called "Ship Code Faster with Claude Code on Vertex AI." It walks through what Claude Code can do and how to set it up on Vertex AI, which is part of Google Cloud. The session relies on live demonstrations that show Claude Code handling real coding tasks end to end. It also answers some of the top questions from the developer community about building with Claude on Vertex AI. The featured speakers are Ivan Nardini, Developer Relations Engineer (AI/ML) at Google Cloud, and Roy Arsan of Applied AI at Anthropic.